Judging an integration of single-cell datasets from different technologies involves two questions: whether the batches mix, and whether the biology is conserved. ASW_batch and graph connectivity address the first question. NMI, ARI and ASW_label address the second. This grouping into batch mixing and bio conservation is how the sysVI (System Variational Inference) reference of the scvi-tools skill, in the bio-research plugin of `anthropics/knowledge-work-plugins`, presents its key metrics.